**What's the earliest event I can expect in the Compliance API Activity Feed?**

*Our organization has existed for years, and I heard the feed keeps six of them.*

Six years is how long activity is retained, but the starting line is the moment the Compliance API was first enabled for your organization. The Activity Feed, the log of who did what and when, doesn't record retroactively, and earlier activity isn't backfilled.

Access Transparency events are an exception. If your organization is enrolled in Access Transparency, those events are recorded even while the Compliance API is off, so some of them may be dated before first enablement.